A board-game retailer's intern proposes a tidy-up of the Amazon S3 bucket that receives data from the shop's Claude workspace: move the stale-looking files into an archive folder and delete the orphans. The lead developer has to approve or reject it.

Rejecting it is right. This bucket is customer-owned storage for Enterprise Frontier Safeguards (EFS), a Claude Platform beta, and the objects that Anthropic writes there are to be left as they are. That includes leftovers, meaning objects under `slab/`, `slab-manifest/`, or `media/` that no lifecycle rule in the setup files deletes, for as long as a workspace uses the bucket.

If the retailer can't keep the leftovers, it should raise that with its Anthropic account team. The one exception is when it is deleting the storage destination, the step that ends Anthropic's use of the bucket, which has its own cleanup steps.